A retail chain promotes two regional managers and moves one out, and Kwame, who builds its internal admin portal, must update who holds a certain phone admin profile. In the Zoom Phone API, a phone role has two sub-resources, members and targets, and each supports GET, POST and DELETE.

```
GET    /phone/roles/{roleId}/members   ListRoleMembers
POST   /phone/roles/{roleId}/members   AddRoleMembers
DELETE /phone/roles/{roleId}/members   DelRoleMembers
GET    /phone/roles/{roleId}/targets   ListPhoneRoleTargets
POST   /phone/roles/{roleId}/targets   AddPhoneRoleTargets
DELETE /phone/roles/{roleId}/targets   DeletePhoneRoleTargets
```

Kwame's change uses the `members` path: he lists the members in the role, adds the two managers and deletes the one who moved. The `targets` path lists, adds and deletes phone role targets with the same three methods. The only ID in any of the six paths is `roleId`. They appear under Phone Roles in the Zoom plugin's Zoom Phone reference, in Anthropic's knowledge-work-plugins repository.